`enable_lid: false` is a setting in the Zoom RTMS transcript handshake that turns off Language Identification auto-switching and keeps the transcript on the chosen `src_language`. The Zoom Plugin's RTMS connection reference recommends it in three situations: when the meeting should stay on a known language, when language switching is undesirable, and when more predictable downstream transcript processing is wanted.